**The claim-path permissions of cma-dispatcher**

`cma-dispatcher`, from Anthropic's `anthropic-cli` repository, runs once per Claude Managed Agents (CMA) environment per Kubernetes namespace. It polls the environment's work queue and gives each session a sandbox pod through Kubernetes Agent Sandbox. With `-claim-mode sandbox_claim`, known as the claim path, it obtains that pod by creating a SandboxClaim that names a warm pool. The claim path exists only at API version `v1beta1`.

On this path the dispatcher needs a namespaced Role with four rules:

| API group | resource | verbs |
|---|---|---|
| `extensions.agents.x-k8s.io` | `sandboxclaims` | create, get, list, watch, delete, patch |
| `extensions.agents.x-k8s.io` | `sandboxwarmpools` | get |
| `agents.x-k8s.io` | `sandboxes` | get, list, watch, patch |
| `""` (core) | `pods` | get, list, watch |

SandboxClaims get the widest grant, six verbs, and they are the objects the dispatcher creates and deletes for sessions. Warm pools get the narrowest grant, a single `get`. The `sandboxes` rule has four verbs, with neither create nor delete among them. Pods are read-only through get, list and watch. Claims and warm pools belong to the `extensions.` group, while Sandboxes belong to the group without that prefix.

One requirement sits outside the namespaced Role. A claim-path sandbox pod authenticates with a projected service-account token, and the dispatcher verifies the token with a Kubernetes TokenReview. For that, the dispatcher also needs a ClusterRoleBinding to `system:auth-delegator`. The claim path's preflight checks use SubjectAccessReviews to confirm that the dispatcher's ServiceAccount holds each verb and may create TokenReviews.